`platform.claude.com/workspaces/default/resources/mcp-tunnels` opens the MCP tunnels page of the Claude Console, the starting point of the quickstart for this Claude Platform research preview. On that page, a developer first selects a workspace with the picker in the sidebar, since each tunnel belongs to one workspace. Next comes **New tunnel**, followed by a name. The **Set up programmatic access** option stays off, because the quickstart provisions credentials manually.